Only one tier of Anthropic's `market-researcher` managed-agent template, from the anthropics/financial-services repository, is exposed to untrusted third-party reports and issuer materials. That tier gets just two tools, `Read` and `Grep`, and no connectors at all. Its results come back as JSON that has been capped in length and validated against a schema. The worker in this position is named `sector-reader`.